Workload Authorization Grant (WAG), an open standard for agent access built on OAuth, uses no shared keys and scopes access to the permissions of the individual agent. Anthropic describes three results for enterprises. Each agent can be traced across systems, each can be given only the access it requires, and access can easily be revoked without affecting other deployments.